**Blocking indirect routes back to the host in srt**

A cloud instance may have a public address provided by 1:1 NAT, a router may forward a port to the machine, and a container or VM may expose a host-gateway alias. Each leads to the host, yet none is assigned to one of its interfaces, so Anthropic Sandbox Runtime (srt) does not deny them on its own when it checks what an allowed hostname resolves to. To close these routes, add the addresses to the setting `network.deniedResolvedAddresses`.